**One worker downloads a dataset, another cleans it**

When one agent saves raw data to disk and a second agent has to process it, both need access to the same storage. Claude Managed Agents (beta) gives them that access when they belong to a single session in which a lead agent hands out tasks. All agents in that session share one container and one filesystem, so the file is already in place for the second agent. The lead is the coordinator, the agents it delegates to are subagents, and the arrangement is called a multiagent session.